**Does the alts brief dump everything it knows about a client into the document?**

No. The alts-brief skill in the Claude for Financial Advisors plugin instructs Claude to treat client data as confidential and to include only what is needed for the review at hand. The brief, which Claude writes first as a markdown file, carries client data about a household's alternative investments, so it is meant to hold what that review requires and nothing more. Client information that the alternatives review does not call for is left out of the document.